A community manager at a software company has a new Slack channel where nothing has been stored yet about how Claude should respond. Before storing a choice, he asks what happens in the meantime and whether he can undo it afterwards.

The Claude Tag setting is `reply_mode`, which controls how Claude takes part in a channel. The Anthropic Terraform provider's reference for the `anthropic_beta_claude_tag_slack_workspaces` data source (public beta) gives the rules. A null `reply_mode` on a channel means the channel stores none yet. Claude then follows the reply mode chosen in Slack, if one was chosen, and otherwise uses `automatic`.

Storing a mode is a one-way step: a stored reply mode can be changed but never cleared. He could later move among `always_awake`, `automatic`, `mention_only` and `thread`, but the channel could not return to null.